**The trust policy checkbox in Claude Tag's AWS role dialog**

The checkbox **The role's trust policy requires the subject prefix shown above** is a confirmation step in Claude Tag's Connect an AWS role dialog, and selecting it enables the **Connect role** button. The **Subject prefix** is `wimse://identity.anthropic.com/org/<your organization ID>/agent/`, the start of the `sub` value in every identity token Claude presents for your organization. Tick the box only when the IAM role's trust policy restricts `sub` in one of two ways: to one or more full subjects under that prefix, or to the prefix plus `*` under `StringLike`.